To recognize an Anthropic-defined tool in an Inference hooks rule, a Claude Enterprise organization's AI security server compares the full versioned string, for example `web_search_20250305`, and does not split it into name and date. That string is `tool_info.tool_type`, sent in tool call frames for all tools of type `"platform"` and some of type `"client"`. The name of a tool's server or tool group is also supplied for some tools, but it can't be relied on as a stable identifier. It arrives as `tool_info.toolset_name`.